**Enum for message thread errors: how many members, and what are they?**

Five. Message threads on the Claude API (beta header `message-threads-2026-08-12`) report them in `error.details.error_code`:

| `error_code` | Status | `error.type` |
| --- | --- | --- |
| `thread_not_found` | 404 | `not_found_error` |
| `thread_fingerprint_mismatch` | 400 | `invalid_request_error` |
| `thread_already_continued` | 400 | `invalid_request_error` |
| `thread_continue_in_flight` | 400 | `invalid_request_error` |
| `thread_unsupported_request` | 400 | `invalid_request_error` |

Each of these comes back before the model runs. The rejected request consumes no tokens, the stored conversation stays as it was, and the thread's expiry time doesn't move. Make the field optional in your type, since some 400 errors on requests with `thread` carry no `error_code` at all.